# Questions and Answers: Overriding Defaults in the Anthropic Java SDK

**Can I stop using OkHttp altogether?**
Yes. The `anthropic-java-core` artifact works without OkHttp. Depend on it in place of `anthropic-java`, implement the `HttpClient` interface in a class of your own, and use that class to construct `AnthropicClientImpl` or `AnthropicClientAsyncImpl`.

**What happens if I override the Jackson version in Maven or Gradle?**
Jackson is the library behind the SDK's JSON handling, and 2.19.4 is the version the SDK depends on by default. An override to 2.13.4 or higher is compatible. If the SDK detects an incompatible version at runtime, it throws an exception.

**Can that runtime check be switched off?**
It can, through `checkJacksonVersionCompatibility` on `AnthropicOkHttpClient` or `AnthropicOkHttpClientAsync`. The option is meant for the case where the SDK threw an exception although you are certain the version is compatible. There is no guarantee that the SDK functions correctly without the check.

**Does a compatible version mean Jackson cannot cause trouble?**
Older Jackson versions contain bugs that can affect the SDK. Not all of them have workarounds in the SDK, so you are expected to upgrade Jackson when you hit one.

**How do I get past the typed object to the HTTP response?**
Add `withRawResponse()` before the call. With `client` as an `AnthropicClient` and `params` as a `MessageCreateParams`:

```java
HttpResponseFor<Message> message = client.messages().withRawResponse().create(params);
int statusCode = message.statusCode();
Message parsedMessage = message.parse();
```

The `headers()` method on the same object returns the response's `Headers`, and `parse()` yields the deserialized `Message`.